Community input in issue #712 of the GitHub repository anthropics/claude-code received special thanks from Anthropic when one Claude Code feature launched. That feature is hooks, and the release that introduced it was version 1.0.38 of the terminal coding tool. Anyone looking for how hooks work can read the documentation page at https://code.claude.com/docs/en/hooks.